A media group runs several linked organizations under one Claude Enterprise parent organization. Its reporting script uses a Compliance Access Key that covers the parent and carries `read:compliance_org_data`, yet the plugin list only ever shows the newsroom's add-ons and nothing from the podcast division.

This is how the Admin API's Plugins API behaves: one read call reads one organization. By default, a key covering the parent reads the linked organization in which the key was created, here the newsroom. To read another one, the script passes the `organization_id` query parameter, set to the linked organization's UUID or its `org_`-prefixed ID:

```text
?organization_id=91012d09-e48b-438e-a489-1bebfd8fa6f9
```

Covering the whole group means repeating the call for each linked organization. The parameter behaves identically on the read endpoints of the Connectors API, which is in beta for Claude Enterprise. Both sets of reads require the Compliance API to be on.